On-call staff for a moving-company estimate writer get paged whenever its sandboxed worker sees a `401` from the Claude API. The pages cluster just after the back end renews a mover's tokens, and the worker uses Anthropic's C# SDK on its own.

This is expected under Linked billing, the Claude Platform OAuth beta feature that gives each customer an access token billing only that customer. Once the tokens are refreshed, requests that still carry the earlier access token start getting a `401` within a few minutes.

A client can respond by reading the credentials file again and sending the request with the new token. With the C# SDK or the TypeScript SDK on its own, that one request fails instead. The worker should send the failed request once more, because the next request uses the new token from the file.